**Q: How do I give one custom role its own set of models and effort caps in Claude Enterprise? One model shows up but won't switch on.**

Click the role, select its "Models" tab, and switch each model on or off under Model access. To cap effort (computation per response), click the gear icon next to a model and choose a level, which can't exceed the organization's cap. Then click "Save." A model that's disabled at the organization level still appears in this tab but can't be enabled until it's turned on for the organization, which would explain what you're seeing. Also, only a model that the role grants access to can be chosen as that role's default model.